AI Fluency for Scientists (beta), a Claude Academy course, is meant for working scientists in the life sciences, whether their work is at the bench, computational or clinical. Learners need no prior experience with AI. The lessons are short, at 2 to 7 minutes each, and most of them are hands-on exercises carried out in Claude.